To know who a person is and when the business last dealt with them, an owner using Anthropic's Small Business plugin can look at a single row. That row carries the person's Name, Company, Email, Phone and Role, a First seen date, a Last contact field that updates automatically each time an activity is logged, and Notes. Those columns form the Contacts tab of the lightweight CRM, the spreadsheet-style system that the crm-autopilot skill defines for owners who have no CRM.